After a year of plain model calls, a travel-planning service is adding long-running agents that hold sessions and keep memories. Its AWS role can call Claude but cannot create an agent or start a session. On Claude Platform on AWS, the managed policy for a principal that must run inference and also use every Claude Managed Agents action is `AnthropicLimitedAccess`.

This policy begins with all the actions of `AnthropicInferenceAccess`, the narrowest managed policy for inference, so existing synchronous and batch calls keep working. On top of that it grants all Claude Managed Agents actions: agents, sessions, environments, vaults, memory stores, webhooks, and self-hosted environment work. It also allows `AssumeConsole`, the action that opens the Claude Console, but only under a condition. The developer attaches `AnthropicLimitedAccess` to the service's IAM role.